An online cooking school wants its instructors to blur a cluttered pantry behind them or swap it for a branded picture. The engineer maintaining the school's app, built on the Zoom Video SDK for Web, needs one call for each option. The video-sdk/web skill of the partner-built Zoom plugin, in Anthropic's knowledge-work-plugins repository, shows that `stream.updateVirtualBackgroundImage()` handles all three cases through its argument: `'blur'` blurs, an image URL sets a custom background, and `undefined` removes the virtual background. The skill says to always check support first with `stream.isSupportVirtualBackground()`; Safari, for one, does not support the feature.

```javascript
const stream = client.getMediaStream();

if (stream.isSupportVirtualBackground()) {
  await stream.updateVirtualBackgroundImage('blur');
  await stream.updateVirtualBackgroundImage('https://example.com/bg.jpg');
  await stream.updateVirtualBackgroundImage(undefined);
}
```

In the real app, each of these three calls sits behind its own button.